No new facts may enter a clinical trial forecast report while one of its parts is being shortened, and every retained number, parameter name, citation and figure reference must come through unchanged. The agent doing the shortening also works without any tools. These limits are set by `clinical-trial-forecast/prompts/condense_part.md`, the prompt template that Anthropic's Clinical Trial Forecast skill uses to cut a report part to its word ceiling.